Novelist Irene learns that Claude Desktop has moved her folder-based Claude Cowork project into her Claude account. She wonders whether her manuscript drafts were uploaded and where last month's sessions went.

The move carries over the project's name, description, and instructions, including any Google Drive links. If the project is linked to a project in Claude, its description and instructions go into that linked project instead. A copy of the project's memory moves too, provided memory is on for her account.

Her drafts did not move. The project's folders and files stay on her computer, and nothing is uploaded or deleted. Earlier sessions on that computer also stay there, listed under the project in Claude Desktop, which is where Irene finds last month's work.